**Q: Where in the Windows registry do the Claude Desktop settings for Claude for Government go, and does it have to be Intune?**

Claude Desktop reads string (`REG_SZ`) values by name under `HKLM\SOFTWARE\Policies\Claude`. Intune works, and so does Group Policy or any tool that writes machine policy. As a `.reg` file:

```text
Windows Registry Editor Version 5.00

[HKEY_LOCAL_MACHINE\SOFTWARE\Policies\Claude]
; substitute the Claude for Government host
"bootstrapUrl"="https://<claude-for-government-host>/gateway-api/user/bootstrap"
"disableDeploymentModeChooser"="true"
"deploymentMode"="3p"
```

Every value is a string, including `true`. The first value points the app at Claude for Government, the second hides the claude.ai sign-in option, and the third keeps the app on Claude for Government. That last one is required on Claude Desktop 4.16336.0 or later; earlier versions read `disableDeploymentModeChooser`, so set both.